Sofia signed in to an MCP server with the wrong test account and wants the MCP Inspector web client to ask her to log in again.

For a server with stored OAuth credentials, **Clear OAuth** appears in two one-click places: an icon in the header to the right of the disconnect button, and a button on the server's card in the server list, whether or not it is connected. Both ask for confirmation, because clearing deletes the stored tokens and client registration, revokes the grant unless **Revoke tokens on clear** is off, and ends a live session. The next connect runs a fresh authorization flow, where she can use the right account. If she already has the server's OAuth Settings open, **Clear stored OAuth state** there also removes the server's tokens and client registration.